**Sign-in and session records in the Compliance API activity feed**

The Compliance API on the Claude Platform lists activities through `GET /v1/compliance/activities`. Each entry in the response's `data` array is an activity object, and its `type` names the event. Several types describe how people sign in with single sign-on (SSO) and how sessions end.

A successful SSO sign-in produces an `sso_login_succeeded` activity. Its `idp_connection_id` field identifies the identity provider connection that the user signed in through. The field can be empty for two reasons. When the sign-in was not matched to one of the parent organization's identity provider connections, the value is `null` or absent. Activities recorded before the field was introduced do not carry it at all. An absent value therefore cannot be taken as proof of an unmatched sign-in, because the record may simply be older than the field.

The same activity has an `mfa_method` field, which is optional and nullable. It takes one of two string values, `"not_used"` or `"unspecified"`.

A second factor magic link has an activity type of its own. When an SSO second factor magic link is used, the feed records `sso_second_factor_magic_link`. This activity has no event-specific fields. It holds the `actor` along with the optional `id`, `created_at`, `organization_id` and `organization_uuid`.

When a user revokes one specific session, the feed records `session_revoked`.

These three types can be requested together with the `activity_types[]` filter, which cannot be combined with `exclude_activity_types[]`:

```
GET /v1/compliance/activities?activity_types[]=sso_login_succeeded&activity_types[]=sso_second_factor_magic_link&activity_types[]=session_revoked
```

A page may hold fewer than `limit` activities while `has_more` is still `true`, so a reader continues paging until `has_more` is `false`.